**Dashboards show a jump in token usage, but traffic is flat**

*We swapped Claude Haiku 4.5 for Claude Haiku 5.5 and the token graphs stepped up overnight. Metrics bug?*

Probably not. Claude Haiku 5.5 shares its tokenizer with Claude 4.7 and later models, and identical input text comes out to approximately 30 percent more tokens than on Claude Haiku 4.5. The exact increase depends on the content, so different workloads can show different steps. Requests, responses and streaming events keep the same shape. What shifts is anything measured or budgeted in tokens: `usage` fields and token counting results read higher for the same text, and a given number of tokens holds less of it.